Waiting for the 30-day warning on a Claude Enterprise MCP tunnel's page means missing the deadline if you supplied the certificate authority (CA) yourself. Read the CA's expiry date from that page in claude.ai, count back more than 90 days, and set your reminder there. Separately, confirm in the install that server certificate renewal runs, since that certificate's date is kept in the install. These duties apply to the **Your own CA** certificate option.